`"summarized"` is the value to assign to `thinking.display` when an application wants summarized thinking from Claude Haiku 5.5. If a Claude API request leaves the setting alone, the response omits the thinking text. This default is a behavior change from Claude Haiku 4.5, so integrations that log or present the model's thinking need to add the setting when they migrate.